**I filtered my observability dashboard by my own app's service name and see nothing from Claude. Did the export break?**

You may just be filtering on the wrong value. Spans that the Claude API sends to an OpenTelemetry destination (the OTLP endpoint you registered) are found under the platform's service name, so set this filter in your observability platform:

`service.name` = `claude-platform`

If that shows nothing, check two things. The request or Managed Agents session must have run in a workspace that the destination covers, and the **Delivery** column on the Claude Console's OpenTelemetry settings page should show **Healthy**, which can take about a minute.